Both `.Aggregate()` and `.CollectAsync(aggregator)` lead to the final `Message` of a stream in the Claude API C# SDK. The first returns the finished message directly. The second feeds events into an aggregator object while the code handles them. Only one belongs on a given stream, since each pass sends a new request.

```csharp
// Final message only
Message first = await client.Messages.CreateStreaming(parameters).Aggregate();

// Alternative: events and final message
var aggregator = new MessageContentAggregator();
await foreach (RawMessageStreamEvent streamEvent in client.Messages.CreateStreaming(parameters).CollectAsync(aggregator))
{
    // handle the event
}
Message second = aggregator.Message();
```